**Audit checklist: three assumptions to retire in Claude Platform code**

Each item below names an assumption that older integrations may hold, the change announced in December 2026, and what to inspect.

**"Our TLS setup will keep connecting."** New certificates with P-384 keys are coming to the Claude API, Claude Console, and claude.ai. For most clients nothing has to change.
- List every client and proxy on the path, and flag any that use TLS 1.2 without P-384.
- For flagged ones, turn on TLS 1.3 (recommended) or P-384 now.
- Review your pins wherever these certificates are pinned.
- Plan for TLS 1.3, which will become mandatory for the Claude API.

**"The newest plugin version is the one members have."** When an organization-owned plugin gets an update through Git sync, that update can be held for its content scan while members stay on their current version.
- Search Plugins API code for logic that treats the newest version as the served one, and update it.
- Don't count unchanged behavior in your organization as proof that you are unaffected, since the change arrives gradually.

**"Schema-constrained output always matches the schema."** On models later than Claude 5.5, a response using structured outputs or strict tool calls can end with the stop reason `schema_enforcement_failed`. This is rare, and it reports that the output didn't match the schema you supplied.
- Add code that handles this stop reason.
- Update the SDK.
- Finish both tasks before switching models.